**Q: Some of our users still connect over SSE, but we've added Streamable HTTP. Do I have to pick one for our MCP Registry entry?**

You can list both. A remote server in the MCP Registry (currently in preview) can support the two transports simultaneously at different URLs. Give the `remotes` array in `server.json` one entry per transport, each with its own `type` and `url`:

```json
"remotes": [
  {
    "type": "streamable-http",
    "url": "https://analytics.example.com/mcp"
  },
  {
    "type": "sse",
    "url": "https://analytics.example.com/sse"
  }
]
```

Streamable HTTP is the transport remote servers should use. SSE is deprecated, so an `"sse"` entry should be published only to support existing clients, which is your situation.